The `recording.completed` payload, as shown in the WebSockets event reference of the Zoom plugin for Claude, puts the meeting's `id`, `uuid`, `host_id`, `topic`, `start_time` and `duration` in `payload.object`, together with `total_size`, `recording_count` and a `recording_files` array. Each array entry can carry `id`, `meeting_id`, `recording_start`, `recording_end`, `file_type`, `file_size`, `download_url` and `status`. The first file in the example is:

```json
{
  "id": "file123",
  "meeting_id": "abcdefgh-1234-5678-abcd-1234567890ab",
  "recording_start": "2024-01-25T10:01:00Z",
  "recording_end": "2024-01-25T11:00:00Z",
  "file_type": "MP4",
  "file_size": 104857600,
  "download_url": "https://zoom.us/rec/download/...",
  "status": "completed"
}
```